**Is `kms:ListKeys` mandatory for attaching a KMS key to a workspace on Claude Platform on AWS? Trying to keep the role small.**

No, it's optional. With customer-managed encryption keys (CMEK) on Claude Platform on AWS, `kms:ListKeys` matters only if you want to pick the key from a list, and that convenience needs `kms:ListKeys` together with `kms:DescribeKey`.

The attach step itself requires the IAM principal you sign in with to have one workspace action, either `aws-external-anthropic:UpdateWorkspace` or `aws-external-anthropic:CreateWorkspace`. It also requires three AWS KMS actions on the key: `kms:DescribeKey`, `kms:Encrypt` and `kms:Decrypt`. A small role can therefore drop `kms:ListKeys`, but it has to keep `kms:DescribeKey`, because that action is part of the required set for attaching whether or not you use the list.